Natoma's page in the Claude marketplace lists eight database and collection tools among the 20 tools it shows for the plugin:

- `list-collections`
- `list-databases`
- `collection-indexes`
- `Collection-schema`
- `find`
- `insert-many`
- `collection-storage-size`
- `aggregate`

The multi-word names are joined with hyphens. `Collection-schema` is the only one of the eight that the page spells with a capital first letter.